Green `#008000` text on a white cell indicates a cross-tab link, black text on white indicates a formula, and blue `#0000FF` text indicates an input such as a historical figure or an assumption driver. Inputs sit on either light grey `#F2F2F2` or white fill. Unless the template or user specifies otherwise, this is the styling that the 3-statement-model skill, from Anthropic's anthropics/financial-services repository, tells Claude to apply to a financial model template.